**Verifier throws "nonce missing" on an ID token from Claude sign-in. Shouldn't the server always add one?**

The server only echoes what you provide. For signing in with Claude (a Beta Service), the `nonce` claim holds the `nonce` from your authorization request and is absent when you sent none. Sending a random value is recommended, and if you do, check it in the sign-in's ID token. An ID token from a refresh has no `nonce`, so skip the check there.

While you're in the verifier settings, expect `iss` to be `https://identity.anthropic.com/users` and `aud` to be your app's client ID. The `auth_time` claim in a sign-in's ID token gives the time the person last authenticated to Claude.